**A file tool and a browser in one agent: where should downloads go?**

They should go somewhere the file tool cannot reach, and the same holds for a shell or any other tool Claude can call. The folder is the developer's to create, using mode `0700`, and to mount with the options `noexec,nosuid,nodev`. Once prepared, it is passed to the file policy of the browser toolset (beta, Python and TypeScript SDKs) as `download_dir`, written `downloadDir` in TypeScript.